A podcast app team wants its Slack assistant to write to exactly two repositories, leaving its read-only access untouched. The developer wonders whether to resend everything, and whether order matters.

Update Bundle Repositories in the Claude Tag API (beta, for Claude Enterprise organizations only) treats each of a Claude Tag Bundle's two lists separately. A list of entries replaces that list, ignoring order, letter case, and repeats. An empty list or `null` clears it. A field that is left out changes nothing in that list.

This JSON body replaces the write access list and leaves `read_only_repositories` alone:

```json
{"repositories": ["acme/player", "acme/feeds"]}
```

Sessions that are already running also get the update, but not immediately, so a check made right after the request may still show the earlier access.